Dev is writing a PRD (product requirements document) for a reporting feature and will pitch it to leadership. His draft is full of percentages but has no customer voice, and the related requests are scattered under a dozen different wordings.

A feedback analysis workbook created by Claude can include two parts that help. The quote repository collects the most representative, compelling quotes for each theme. It is meant for persuasion, since a roadmap pitch or PRD needs users' own words more than summary statistics. The feature request tracker helps group related asks, estimate impact and build a case for why something deserves prioritization, or why it doesn't.

Dev gives Claude his support tickets, survey responses and interview transcripts and asks for a workbook. He draws quotes from the repository and uses the tracker to support his argument.